# Decision guide: when the cease-desist skill brings in a person

The cease-desist skill in the IP Counsel (`ip-legal`) plugin of Anthropic's anthropics/claude-for-legal repository drafts and triages cease-and-desist (C&D) letters. At several points its instructions have Claude stop, show an approver or pass the work on.

**Is the practice profile configured?**
Claude's first instruction is to read `~/.claude/plugins/config/claude-for-legal/ip-legal/CLAUDE.md`. If it is absent or contains `[PLACEHOLDER]` markers, the run stops and the user is pointed to `/ip-legal:cold-start-interview`. Enforcement posture, approval matrix and practice-area mix must be configured for the skill to give useful output.

**Who approves an outgoing letter?**
The answer sits in the C&D row of `## Enforcement posture → Approval matrix` in that profile. Claude is to pull the approver and any automatic escalations, and to show both plainly in the pre-delivery gate, the checkpoint that runs before a final draft is written to disk.

**Is the user a lawyer?**
If not, the user receives a one-page brief to take into a conversation with an attorney before the gate clears.

**What did triage of a received letter recommend?**
- For a firm response, Claude offers to continue in `/ip-legal:cease-desist --send` with the response context already filled in.
- For pre-emption through a declaratory judgment (DJ) action or a TTAB cancellation, Claude drafts nothing and escalates to outside counsel, following the profile's IP litigation row.